Traffic to an NFT gallery's blockchain endpoint has grown, and the site's maintainer notices that one type of call accounts for much of it. She wants a cap on the endpoint as a whole and a separate cap on that one method, and she expects to revise the second cap later.

The QuickNode connector for Claude handles rate limits at both levels. For the endpoint itself there is `update-endpoint-rate-limits`. For individual methods there are four tools:

- `list-endpoint-method-rate-limits` shows the existing method limits
- `create-endpoint-method-rate-limit` adds one
- `update-endpoint-method-rate-limit` changes one
- `delete-endpoint-method-rate-limit` removes one

According to QuickNode's Claude marketplace listing, rate limits can be configured from natural language, so the maintainer asks Claude for each cap in ordinary words.